An advisor runs many families on the same model, so her analytics library holds several portfolios with nearly identical funds. She wants to be sure the Okafor review isn't run on another family's saved copy. The portfolio-rebalance-review skill in the Claude for Financial Advisors plugin covers this in Step 2b, whose risk and stress analytics read a saved portfolio. Claude is told to begin by listing the advisor's saved households and saved portfolios, since one may already exist from the advisor or from an earlier review. Both lists show saved objects only, so accounts synced from the custodian never appear in them. A saved portfolio whose name isn't the household's is never used without asking, whatever it holds, because another client on the same model can hold the same funds. At most it counts as a candidate.